**A Skill is just files. Why does our approval policy draft make authors test an Agent Skill per model when the files never change?**

The files stay the same, but a Skill's effectiveness varies by model, so a result on one model doesn't stand in for another. That is why enterprises should require testing across the models that the organization uses: Haiku, Sonnet, Opus.

The scope follows your own usage. If your agents run on Haiku and Sonnet, the author's evaluation suite of 3–5 representative queries should be run on both. If some teams also use Opus, include it. Keep that clause in the policy, and make it part of the evaluation required before any production deployment.